**When "sounds true" is not enough**

Some requests to a generative AI model depend on separating an accurate statement from a merely plausible one, and others concern subjects that are new or thinly covered. Both push against the limits of a system that builds its reply from whichever words tend to come next, a mechanism known as Next Token Prediction. Claude Academy's AI Capabilities and Limitations course groups these two cases under one label, the limitation zone.